`ctx.elicit(prompt, input_type)` is listed in Anthropic's mcp-builder Python guide (`anthropics/skills`) as the way a tool requests additional input from users. It is a method of `Context`, the object FastMCP can inject into a tool. The guide's example asks for sensitive information, an API key, with `input_type="password"`, and passes the returned key to the API call.

```python
@mcp.tool()
async def interactive_tool(resource_id: str, ctx: Context) -> str:
    '''Tool that can request additional input from users.'''

    # Request sensitive information when needed
    api_key = await ctx.elicit(
        prompt="Please provide your API key:",
        input_type="password"
    )

    # Use the provided key
    return await api_call(resource_id, api_key)
```